**Is there an API that tells me how many artifacts my org made on a particular day?**

Yes. The Claude API has a beta organization analytics endpoint for this, called Get Artifact Activity: `GET /v1/organizations/analytics/artifacts`. You give it one day, and it reports the artifact-creation activity of your organization for that day. The results are split by MIME type, so Markdown artifacts (`text/markdown`) show up separately from other kinds. You choose the day with the `date` query parameter, written as a UTC date such as `2026-09-01`. The request must be made with an API key that has the `read:analytics` scope.